Nadia, a mobile developer, has three Claude Code plugins in mind. One is a personal helper she wants everywhere. One supports her team's conventions in their app repository. The third is an experiment she'd like to try in that repository without affecting anyone else.

Install scopes, which decide who a plugin is enabled for and where, cover each case:

- **User scope** turns it on for her across every project on this computer. That suits the personal helper.
- **Project scope** turns it on for everyone working in the repository, by way of the committed `.claude/settings.json`. That suits the team plugin, though each collaborator must still install it on their own machine.
- **Local scope** turns it on for her alone, in this one repository. That suits the experiment.

A plugin here means a directory of components, such as skills or hooks, that Claude Code installs as one unit.